# Decision guide: which URL and credential create a telemetry destination?

An OpenTelemetry telemetry destination is a collector endpoint that receives a Claude organization's spans. Creating one is a POST with a JSON body on three platforms. The body and the `anthropic-version: 2026-10-21` header stay the same on all three. The URL, the authentication method, and one AWS header are what change.

**You call the Claude API directly.** POST to `https://api.anthropic.com/v1/organizations/telemetry_destinations` and authenticate with an Anthropic API key:

```bash
-H "Authorization: Bearer $ANTHROPIC_API_KEY"
```

**You use Claude Platform on AWS.** The host is regional, so the URL becomes `https://aws-external-anthropic.$AWS_REGION.api.aws/v1/organizations/telemetry_destinations`. AWS SigV4 request signing takes the place of the Anthropic key, and the request also carries an `anthropic-workspace-id` header:

```bash
--aws-sigv4 "aws:amz:$AWS_REGION:aws-external-anthropic" \
--user "$AWS_ACCESS_KEY_ID:$AWS_SECRET_ACCESS_KEY" \
-H "x-amz-security-token: $AWS_SESSION_TOKEN" \
-H "anthropic-workspace-id: $ANTHROPIC_AWS_WORKSPACE_ID"
```

**You use Google Cloud (Anthropic managed).** The URL embeds your project: `https://claude.googleapis.com/v1/projects/$ANTHROPIC_GOOGLE_CLOUD_PROJECT/locations/global/claudeOrganization/invoke/v1/organizations/telemetry_destinations`. The Bearer token is a Google access token rather than an Anthropic key:

```bash
-H "Authorization: Bearer $(gcloud auth application-default print-access-token)"
```

Two details help tell the options apart. All three URLs end in `/v1/organizations/telemetry_destinations`, so only the part before that path moves. The Claude API and Google Cloud both use an `Authorization: Bearer` header but fill it with different credentials, while AWS signs the request with an access key, a secret key, and a session token.